Two naming styles sit side by side in a TypeScript driver for Claude's browser toolset, which is in beta in the Anthropic SDK. Settings and helper fields are camelCase, so the URL check is passed as `urlPolicy`, the state report as `browserState`, the tool runner's eager flag as `runToolsEagerly`, and an image's type as `mediaType`. Wire-style names stay snake_case. The click action is overridden as `left_click`, a tab is identified by `tab_id`, and the state report lists changes under `state_changes`:

```typescript
state_changes: backend.drainChanges()
```